**The `<tone_preference>` reminder for Claude Opus 5**

The `<tone_preference>` block below is an example of a short reminder about response length, written as ordinary prompt text. It goes near the end of a long system prompt for Claude Opus 5:

```text
<tone_preference>
Keep outputs reasonably concise.
</tone_preference>
```

The reminder is paired with the main conciseness instruction, such as "Keep responses focused, brief, and concise." In a long system prompt, use the two together.